Ledger Reconciliation (`RECONCILIATION_LEDGER`) is the TRES Finance report that reconciles on-chain data against the books. The tres-report-advisor skill in the TRES Finance plugin for Claude Code describes it as the most comprehensive reconciliation report, with 57 columns, 7 tabs and 5 check layers. The skill adds a condition: if a user only needs a simple roll-forward check, Asset Roll Forward (`ASSET_ROLL_FORWARD`) is lighter and faster.